Enterprise Frontier Safeguards (EFS), in beta, should go in a new organization when a company has both a Business Associate Agreement (BAA) with Anthropic and Legacy Zero Data Retention (ZDR). Such a company should not confirm that its current organization is free of protected health information (PHI), whether in the Verification Portal or through its account team.